Threshold compaction is not HIPAA eligible. The Claude Platform feature, a beta that automatically summarizes older conversation context when a token threshold is reached, has two data handling statuses, and they differ. Under zero data retention it is eligible, with restrictions for Covered Models, while under HIPAA its status is "Not eligible."